**`offline_access` as the marker of a refresh token**

`offline_access` is the scope whose approval gives a Linked billing connection a refresh token, under Claude Platform OAuth (beta). Its presence sets the procedure for relinking while the connection is still active: end the connection first, then collect a new approval. What counts is whether the connection was issued a refresh token, and your own storage has no bearing on that. A refresh token that you've since lost still puts the connection in the unlink-first group.